**Does the AWS region still matter once the model ID has a regional prefix?**

*New to Bedrock, so bear with me. My Claude model ID on the `bedrock-runtime` endpoint starts with `au.`, and my client is still pointed at `us-west-2` from an earlier test. I figured the prefix decides the geography, so the client region is irrelevant?*

It does matter, and the two settings must agree. When a Claude model ID on Amazon Bedrock carries a regional prefix (a short geography code that selects a regional, or CRIS, endpoint), you have to send the request to an AWS region covered by that prefix. For `au.`, an example of a covered region is `ap-southeast-2`. For `us.`, `us-west-2` is one. In your case, point the client at `ap-southeast-2`, or keep `us-west-2` and use the `us.` prefix if your model takes it.